A chief of staff at a software company wants a colleague to review how the organization's Claude settings measure up against recommended practice. She does not want to make that colleague an Owner merely so that he can look.

Role-based access controls in Claude Enterprise solve this. Her organization can create a custom role that lets people view the security center without making them an Owner; Anthropic's example of such a role is a security auditor. The security center is where Claude Enterprise compares an organization's settings with Anthropic's configuration best practices and shows each control's status, and Anthropic announced it as generally available on December 9, 2026. She has the custom role created and gives it to her colleague, who can then view the security center without holding the Owner role.